**Q: My watchlist has two state attorneys general and an EU data protection authority. Does the regulatory-legal plugin ship with a list of their feed URLs?**

It doesn't rely on one. For regulators other than US federal agencies, such as state AGs, California's CPPA, EU DPAs, sector-specific regulators and non-US regulators, the `/regulatory-legal:cold-start-interview` skill in Anthropic's claude-for-legal repository tells Claude to ask for your preferred feed URL or direct you to the agency's website to find the current feed. The skill's reason is short: "Feed URLs change; don't rely on a cached list."

Where a named regulator has no known free feed, Claude flags it, asks how you currently track that regulator, and records the manual-entry fallback, in which you paste in developments yourself.